# Worked Example: Reading a Clause in the Legal Productivity Plugin's Playbook Template

The README of Anthropic's Legal Productivity Plugin includes an example `legal.local.md` file, a template for recording an organization's negotiation positions. Its first contract entry reads:

```markdown
### Limitation of Liability
- Standard position: Mutual cap at 12 months of fees paid/payable
- Acceptable range: 6-24 months of fees
- Escalation trigger: Uncapped liability, consequential damages inclusion
```

These three lines show the template's pattern. A clause is recorded as a standard (or preferred) position, in most cases an acceptable range or alternative, and an escalation trigger. Suppose that a contract caps liability at 18 months of fees. That figure differs from the standard 12 months but lies within the 6-24 month range. Uncapped liability, by contrast, matches the escalation trigger.

Limitation of liability is one of six clause types under Contract Review Positions. The others are indemnification, IP ownership, data protection, term and termination, and governing law. Two further parts follow: NDA Defaults, for non-disclosure agreements, and Response Templates, where a team configures paths to template files or inline templates for common inquiries.

The `/review-contract` command puts these positions to use. It reviews a contract against the negotiation playbook, flags deviations, generates redlines (marked-up edits to contract wording) and provides business impact analysis.

The example values carry a condition. The plugin's default playbook examples reflect U.S. legal positions and jurisdictions (Delaware, New York, California). A team under another legal system, such as the EU, UK, Netherlands or Australia, must customize `.claude/legal.local.md` to its jurisdiction's legal requirements, standard contract terms and compliance obligations before relying on the plugin's analysis.